**I heard each async call gets a short reference. Should I put it in `tool_use_id` when I send the late result?**

No. With async tools on the Messages API, the Claude API adds text to running and late results, and that text labels every async call with a short reference. The reference exists for Claude alone. It's a different thing from the call's `id`, and your application has no reason to send it or extract it.

A late result is just another `tool_result` block for the same call, identified as usual:

```json
{ "type": "tool_result", "tool_use_id": "toolu_01", "content": "Job 12: 227 passed, 1 failed: test_login" }
```

Track running calls in your own application without relying on the reference.